**Q: Two teams, same skill name. What should happen, per the single-agent-loop-kit template?**

Loading should fail. The "Shipping a skill" checklist in `skill/templates/CONTRIBUTING-skills.md` of anthropics/single-agent-loop-kit says a skill's name must not already be taken, and it spells out the collision behavior: "Two skills with one name must fail to load, not replace each other." One team's skill is never supposed to overwrite another team's skill that shares its name. The first item on the same checklist is that the skill has a named owner. Both conditions belong to the list of things that must all be true before a skill is ready for review.